**The `format` object inside `output_config`**

Within a Claude Messages API request (`POST https://api.anthropic.com/v1/messages`), `output_config.format` holds the raw JSON schema used by structured outputs, the feature that makes Claude's response follow a schema. The object has two members here: `type`, set to `"json_schema"`, and `schema`, which contains the schema as plain JSON.

```json
"output_config": {
  "format": {
    "type": "json_schema",
    "schema": {
      "type": "object",
      "properties": {"name": {"type": "string"}},
      "required": ["name"],
      "additionalProperties": false
    }
  }
}
```